Every attempt to save a museum audio-guide agent comes back with a 400. The developer had added a function that opens exhibit records and called it `read`, then tried `mcp__exhibits` to look tidy, with the same result.

Claude Managed Agents restricts the names of custom tools, the tools that your application runs. A name can't start with `mcp__` or `ant__`, and it can't match a built-in agent tool's name: `bash`, `read`, `write`, `edit`, `glob`, `grep`, `web_fetch` or `web_search`. Either mistake returns a 400 error. A name such as `get_exhibit` passes.

An agent that already stores an `ant__` tool faces two more rules. It accepts only an update that sends `tools` without that tool, and a new session that would run with such a tool is refused with a 400. Because updates replace `tools`, resend each remaining custom tool's `permission_policy`, or it silently resets to the default.